Before linking her diet tracker to an AI assistant, a software tester wants to know exactly which functions the connection exposes. A list of names would satisfy her more than a description of benefits.

The Alma listing in the Claude marketplace supplies one. Alma is an AI nutrition coach, and its listing shows five tools:

```
get_user_profile
get_meal_data
get_alma_score_data
get_goals
get_weight_history
```

Each name begins with `get_`. Going by the names, the tools concern the user's profile, meal data, Alma Score data, goals and weight history. The listing also says that connecting Alma brings logged meals, nutrient gaps, Alma Score trends and coaching history into Claude conversations, so the tester can read the five tool names alongside that claim when deciding whether to add Alma to Claude.